**`provider_config` in the Python registration call**

`provider_config` describes the customer's bucket when the Python SDK registers it for Enterprise Frontier Safeguards (EFS) through the Claude Platform Admin API. For Amazon S3, its `type` is `aws`:

```python
client = anthropic.Anthropic()

storage = client.beta.organization.external_storage.create(
    display_name="Example Co retention",
    user_profile_id="uprof_011CZkZCu8hGbp5mYRQgUmz9",
    provider_config={
        "type": "aws",
        "account_id": "444455556666",
        "bucket_name": "exampleco-claude-retention",
        "region": "us-east-1",
    },
)

print(f"id: {storage.id}")
print(f"status: {storage.status.type}")
```

For Google Cloud Storage, keep the request and swap in a `gcp` `provider_config`. Java and PHP call the field `providerConfig`, while C# and Go call it `ProviderConfig`. Always send `user_profile_id`, which can't be added later.